Sana from Workday, the connector between Claude and Workday's agents, is meant to carry new agents as well as current ones. Its Claude marketplace listing says that as Workday adds agents, admins can make them available in Claude through the connector already in place. The step belongs to admins: they are the ones who make an added agent available.